An error handler that branches only on HTTP status and `error.type` will lump together four conditions with different fixes when it exports local sessions (sessions run on users' machines) through the Compliance API. A listing outage, unreadable transcript content, an unevaluated retention setting and unreadable tags all arrive as 503 with the same type, `overloaded_error`. For this family of errors, read the message text and look for `index is temporarily unavailable`, `Captured content`, `retention overrides` or `tags of one or more sessions` to choose the right response.